Conversion and revenue figures reported by Pinterest Ads can be checked against other records, namely GA4 (Google Analytics 4) or aggregate order data. Reconciling the Pinterest reporting with one of those two is the stated purpose of a read-only skill in Pinterest Ads Optimizer - Automations.app, a Claude marketplace plugin. The skill that does this reconciliation is `pinterest-ads-attribution`.